Branding compliance for a Claude Managed Agents (beta) product rests on a general expectation: the product should maintain the partner's own branding. It should not appear to be Claude Code, Claude Cowork or any other Anthropic product, so the expectation extends past the two products named. A partner with questions about compliance contacts the Anthropic sales team at https://www.anthropic.com/contact-sales.